The budget owner is the person with whom a Claude Enterprise admin agrees on spend governance. The admin should bring three things to that conversation. The first is the set of proposed defaults, the second is the review cadence together with who runs the review, and the third is the rule to apply before approving any increase to a spend cap.